**Bundle targets list: does it return every attachment?**

It returns two kinds only. A Claude Tag Bundle is a named set of access such as connectors and repositories, and its targets in the Claude Tag API are its attachments to Slack channels (`slack_channel`) and Slack workspaces (`slack_workspace`). With the Python SDK:

```python
client = anthropic.Anthropic()

targets = client.beta.organization.claude_tag.bundles.targets.list(
    "capp_011CZkZjLP1cWxj5EtMmdgbq"
)

for target in targets:
    print(f"{target.id}: {target.type}")
```

A Bundle attached to anything else has no entry for that attachment in this output, so look it up in claude.ai. The API is in beta and is open only to Claude Enterprise organizations.